**Ask the platform engineer: "My agent used to pace itself"**

*Our overnight refactoring agent ran on Claude Sonnet 4.5 and seemed to know when to wrap up before running out of room. We moved it to Claude Sonnet 4.6, and I can't find the setting that restores that. Which flag did we lose?*

You did not lose a flag, because none ever existed. The behavior you describe fits context awareness, in which a model tracks how much of its context window is still free as the conversation proceeds and manages a long task against that figure instead of estimating it. Exactly two models have it: Claude Sonnet 4.5 and Claude Haiku 4.5. Claude Sonnet 4.6 does not.

For those two models the Claude API supplies the information itself by injecting tags such as this one:

```xml
<budget:token_budget>200000</budget:token_budget>
```

Your old requests never enabled or contained that tag. It is not something developers send, so copying it into the new prompt is not the answer. The API delivers these tags to no other model.

The feature to look at is task budgets, which give a model an explicit budget. Two cautions apply. Task budgets are in beta, and they work only on a model that supports them, so verify support for your chosen model before you build around them.

Switching back may not be open to you either. Claude Sonnet 4.5 is retired on Anthropic-operated platforms. Partner-operated platforms set retirement schedules of their own, so a team running there has to check that partner's dates separately.